Whenever commentary from his chess-coaching app looks thin, a developer raises the effort setting on the Claude API and assumes the output improved. Now he wants to build a cost search on the same belief.

Quality along the effort axis is only weakly monotone. In one measured model family, the high effort notch scored below the low notch on single-run screens. The difference was a tie within the measured noise band of about ±6, yet the high notch used 1.7× the tokens. More effort bought more spending and no detectable gain.

The model × effort staircase walk, which steps through a grid of tiers (rows) and effort notches (columns), never leans on effort raising quality. It relies on two steadier regularities: cost rises with effort within a row, and quality rises with tier at fixed effort. Those figures come from benchmark evals, so he should re-measure on his own chess positions.